**Which organizations can work with RBAC Groups over the Claude API?**

Only Claude Enterprise organizations can. Before writing a script that, for example, deletes a group with `DELETE /v1/organizations/rbac_groups/{rbac_group_id}`, a developer should confirm that the organization is on Claude Enterprise. That endpoint is one operation of the RBAC Groups API, and Enterprise status is the condition for using any part of the RBAC Groups API.